# How access is organized in Claude Tag

Three ideas explain what Claude can reach when it works in Slack through Claude Tag, a product for Claude organizations on Team and Enterprise plans: whose account is used, where access applies, and who controls each setting.

## Whose account

Under agent identity, Claude is given its own accounts in the services it connects to, such as an issue tracker or a data warehouse. The arrangement has consequences for access and for audit logs. When Claude pulls recent issues from a tracker connected with its own account, for example, the tracker's audit log records the request under Claude's account.

## Where access applies

A bundle is a named set of connectors, repositories, domains, plugins, and instructions that can be added to more than one place. The places form three levels: Slack as a whole, then each connected workspace, then the channels in that workspace. Bundles are inherited down through these levels, so a workspace or channel receives what is set above it. Its own instructions and access add to what it inherits. The model setting behaves differently: a workspace's or channel's own model replaces the inherited one.

To give one channel more than the default, open its page from the **Channels** tab at `claude.ai/admin-settings/claude-tag`, click **Add** under **Claude's access**, and pick **Connector**, **Domain**, or **Bundle**.

## Who controls each setting

No single group holds every Claude Tag setting. Control is split among admins, channel members, and users. The Claude Tag settings map is the reference for this split: it names every setting and shows which of the three groups controls it. Setup itself is narrower, since only an Owner of the Claude organization can pair a workspace or turn Claude Tag on.